**A model picker that needs an allow list**

A novel-drafting app lets writers choose a Claude model from a menu. The developer is adding a "keep going" button for chapters that get cut off, and the button should appear only for models that can pick up a paused turn.

Resumable Messages is the Claude API beta feature behind such a button (beta header `resumption-2026-10-08`). It supports these model IDs:

```text
claude-fable-5-2    claude-mythos-5-2
claude-fable-5-1    claude-mythos-5-1
claude-fable-5      claude-mythos-5
claude-opus-5-6     claude-opus-5-5     claude-opus-5     claude-opus-4-8
claude-sonnet-5-6   claude-sonnet-5-5   claude-sonnet-5
claude-haiku-5-5
```

That makes fourteen models: three each in the Fable and Mythos lines, four Opus, three Sonnet and one Haiku. The only supported model with a version 4 number is `claude-opus-4-8`, and the only Haiku model is `claude-haiku-5-5`. The developer stores the list in the app, adds `resumption` to requests for those models, and hides the button for the rest.